Section 8.3.4 of FDA-Clinical-Protocol-Template.md, in Anthropic's anthropics/healthcare repository, lists collection details that a protocol writer supplies. The writer describes which adverse events will be collected as solicited (specifically asked about) and how unsolicited events will be captured, and plans the reporting and data collection system to avoid double capture of an event as both. The time period of collection is included, for example Days 0-28, along with how long serious adverse events are collected, which is usually through the entire study.